Deep mode in the math-olympiad skill has a defined boundary. It is not open-ended exploration, not a literature search, not a way of looking up solutions and not a multi-day investigation. The skill assigns those activities to a different workflow, `math-research`. What remains for deep mode is the same job the earlier solvers had, summed up as "solve THIS problem yourself," with the one difference that the clock is removed.